# Worked example: catching policy drift with `openshell-prover`

Suppose you are running the OpenShell self-hosted sandbox demo from anthropics/claude-quickstarts, where `policy.yaml` defines what each session's sandbox may open and reach. Earlier, you opened a host on one sandbox:

```sh
openshell policy update "$sandbox" --rule-name example --binary /usr/bin/curl --add-endpoint example.com:443:read-only:rest:enforce
```

That edit lives on this sandbox alone and outlasts a stop and start, so the sandbox now differs from the file in the repository. The difference is called drift.

`openshell-prover`, which is installed with OpenShell, checks that one policy allows nothing that a second policy, the boundary, does not. Build the boundary by filling the `SESSION_ID` and `ENVIRONMENT_ID` placeholders into a copy of `policy.yaml`, export the sandbox's policy, and compare the two:

```sh
sed -e "s/SESSION_ID/$session/" -e "s/ENVIRONMENT_ID/$environment/" policy.yaml > boundary.yaml
openshell sandbox get "$sandbox" --policy-only > sandbox.yaml
openshell-prover check sandbox.yaml --boundary boundary.yaml
```

The prover prints `result: exceeds_boundary` and exits 1. It also names a counterexample, a request the sandbox's policy allows and the boundary does not: here `method=GET path=/` on `host=example.com:443`.

Now remove the rule and repeat the last two commands:

```sh
openshell policy update "$sandbox" --remove-rule example
```

This time the output is `result: within_boundary` and the exit code is 0.

A third outcome exists. Exit code 3 means the prover could not decide, and the demo's README therefore says to treat anything but 0 as drift. The check compares two policies and nothing more, so even a 0 says nothing about what the agent did. If the example.com rule was meant for every new session, it belongs in `policy.yaml`.